Being considered is enough to put a lever (a candidate latency change) on record in a measured search on a Claude API workload; being run on the eval is not required. A lever that was unavailable, or that fell outside the budget, is listed just like one that was measured and kept. One row per lever looked at makes up the options table, and the report uses that table as its account of what was tried.